**Annotated listing: the end of each turn in a keep-tail compaction loop (Python SDK)**

Keep-tail compaction, a beta pattern on the Claude API, summarizes old turns and preserves the newest ones verbatim. The fragment below runs inside a loop over `QUESTIONS`, where `turn` counts from 1. It follows an ordinary `client.beta.messages.create` call that used `max_tokens=8192` and whose whole `response.content` was appended to `history`, a `list[BetaMessageParam]`.

```python
conversation_tokens = response.usage.input_tokens + response.usage.output_tokens  # A
if conversation_tokens > COMPACT_AT_TOKENS and KEEP_TURNS < turn < len(QUESTIONS):  # B
    split = -2 * KEEP_TURNS  # C
    older, recent = history[:split], history[split:]
    summary = client.beta.messages.create(  # D
        model="claude-opus-5-6",
        max_tokens=16000,
        system=SYSTEM,
        betas=["compact-2026-09-04"],
        messages=older,
        compaction={"type": "summarize"},
    )
    if summary.stop_reason == "compaction":  # E
        history = [{"role": "assistant", "content": summary.content}, *recent]
```

**A.** Output tokens are added because the reply becomes part of what the following request sends. The demo sets `COMPACT_AT_TOKENS = 2000` only so that a brief conversation crosses it. In production the value sits close to the real input budget.

**B.** Size is not the only test. The conversation must also hold more turns than `KEEP_TURNS`, which guarantees that something older exists to summarize.

**C.** One turn is a `user` message and one assistant reply, which explains the factor of two. For `KEEP_TURNS = 2` the list divides four messages from its end, and `recent` starts on a `user` message.

**D.** The model, the `SYSTEM` prompt and the beta match those of the ordinary turns. This call differs in its larger `max_tokens`, its `compaction` argument and its `messages`, which are just `older`.

**E.** Only a stop reason of `"compaction"` triggers the swap. The summary enters the list as an `assistant` message, with the kept messages behind it.